**Scrubbed content, retained history: how memory redaction is logged**

An agent memory document on Claude Platform has a version history, and the stored content of a single past version can be scrubbed while that version still exists in the history. This operation is called redaction. Anyone reviewing the Claude Compliance API activity feed through `GET /v1/compliance/activities` will see a redaction of a historical memory version reported with the activity type `platform_memory_version_redacted`.